**MCP roots: what to use instead**

Roots, a Model Context Protocol (MCP) client feature, was deprecated as of protocol version `2026-07-28` and is scheduled for removal. New implementations should pass directories or files by one of three other routes: tool parameters, resource URIs, or server configuration. A server whose tool works on a particular directory, for example, can take that directory as a tool parameter rather than relying on roots.